**Refusing unlisted hosts without a question**

Priya maintains a build pipeline and lets Claude Code run long jobs in its sandbox while she attends meetings. She already keeps a list of the hosts that those jobs may reach. Her complaint is that she does not want to be asked about any other host, because her answer is always no.

The setting for this is `sandbox.network.strictAllowlist`, which Claude Code 2.1.219 added on July 24, 2026. It denies non-allowlisted hosts, meaning hosts missing from the allowlist, for sandboxed commands without prompting. It fits Priya because the refusal needs no decision from her. The setting concerns sandboxed commands, and any host that her jobs really need has to be on the allowlist, since no prompt will offer to let it through.